The CockroachDB plugin for Claude Code is an entry in the Claude plugin marketplace. It connects Claude Code directly to a user's CockroachDB clusters for hands-on database work. Its listing sums up the scope in one line: "explore schemas, write SQL, debug queries, manage clusters". The plugin combines three core MCP tools, a specialized DBA (database administrator) agent, a set of structured skills and built-in safety hooks.